**Model switches involving Claude Sonnet 5.6**

A model switch happens when a router, a rollback or a fallback moves a running conversation to a different model. When Claude Sonnet 5.6 is on either side of the switch, the application should keep sending the full history to the Messages API. The API itself drops any thinking blocks (the content blocks that hold a model's reasoning) that the target model can't read. Those dropped blocks aren't billed.